**Model IDs that allow thinking off in Claude Code**

`claude-opus-5`, `claude-sonnet-5`, and `claude-haiku-4-5` are examples of models on which Claude Code can turn off extended thinking, the reasoning Claude emits before it responds, when connected to the Anthropic API. Select them by full model ID. An alias such as `sonnet` picks a model where thinking can't be turned off, so it won't work for this purpose.

```text
/model claude-sonnet-5
```